A computer science lecturer is preparing a classroom demo and opens the list of models in Claude Code to pick one. An older model she remembers seeing is no longer listed. A colleague, whose session is still running on that same older model, says it shows up on his screen, and she wants to know why their lists differ.

The explanation is a change in Claude Code 2.1.336, which changed `/model` to leave out retired models, except the one in use. If that older model has been retired, her list hides it because her session is not using it. Her colleague's list keeps it because it is the model in use for him. She opens the picker again to choose from the models it shows:

```
/model
```